A podcast network launched a job to summarize its whole back catalog, then noticed that the wrong folder had been loaded. The developer searches Claude Managed Agents (beta) for an event that cancels the job outright and finds none.

The job is a workflow run, the execution of a dynamic workflow that the agent started, and no client event ends a run. The agent does the stopping, so the developer sends a `user.message` asking for it:

```text
Stop all of your workflow runs.
```

A run stopped this way ends with `result.type: "stopped"`, which the app can check to confirm the cancellation. Two idle states block the message with a 400: `requires_action`, where pending tool calls must be answered first (async tools usually excepted), and `budget_reached`, where the budget must be raised or removed.